**A 404 or `unexpected tool_use_id` error caused by message order**

If a continue request on a Claude Messages API message thread fails with a 404 error or the `unexpected tool_use_id` error, check the order of its content. With async tools, either error can come from a late result, meaning a result for a call made earlier, sitting in the wrong position in `messages`. The correct spot is the first message of the request, before any text in that message. Apart from that rule, late results and running results (for calls still in progress) are sent as ordinary new messages.